Generating a due diligence checklist is the job of one of the slash commands in Claude for Financial Services, the repository Anthropic publishes on GitHub as anthropics/financial-services. That repository bundles skills, slash commands and data connectors by financial-services vertical, and this command belongs to the private-equity bundle. Its name is `dd-checklist`, and its definition sits at `plugins/vertical-plugins/private-equity/commands/dd-checklist.md`, where the description line reads:

```
description: Generate a due diligence checklist
```